Content blocks in a streamed Claude API response have three kinds of event: one for the start, one for a delta carrying an incremental update, and one for the stop. C# code that follows a block through those stages checks each `RawMessageStreamEvent` it receives from the C# SDK. All three method names include `ContentBlock`, which separates them from the shorter `TryPickStart`, `TryPickDelta` and `TryPickStop`. In order, they are `TryPickContentBlockStart`, `TryPickContentBlockDelta` and `TryPickContentBlockStop`.